**If I switch off Scheduled tasks in Claude for Government, that only touches Claude Desktop, correct? Our Claude Code users rely on `/loop`.**

No, it reaches Claude Code too. Turning off **Scheduled tasks** on the admin portal's **Config** page also turns off scheduling in Claude Code, and `/loop` is an example of what stops. Leave the setting on if your Claude Code users depend on that command.

The setting lets members set up tasks that Claude runs on a schedule. It is on by default and applies to Claude Code and to Claude Desktop 2.110.0 or later. Earlier Claude Desktop versions ignore it.